**Compliance API local capture depends on the data arrangement**

The Compliance API adjusts its capture of local sessions, those run on users' machines, to the organization's arrangement with Anthropic. Where ZDR (zero data retention, in its Legacy ZDR form) is in effect for a local session, that session is not captured. Where an organization has HIPAA readiness enabled, capture is limited to Cowork and Claude Code local sessions, and the resulting transcripts are stored for 30 days instead of the usual 6-year default.